A freelance data analyst named Wen uses the Claude API through an individual account. A client has asked her to try scripting team invitations, and she plans to rehearse by running the Claude Cookbook's Admin API notebook (published August 26, 2026) on her own account first.

That rehearsal won't work. The Admin API, Anthropic's REST interface under `/v1/organizations` for managing users, workspaces and keys, isn't available for individual accounts. The notebook requires a Claude Console organization, and the person running it must hold one of three roles there: `admin`, `owner`, or `primary_owner`.

Wen therefore has two routes. She can run the notebook in a Console organization where she holds one of those roles, or someone at the client who already holds one can run it. The `admin` role can only be granted in the Console.